**List Workspaces and the workspace named `"Default"`**

List Workspaces is the Claude Admin API call that supplies the Default Workspace's ID: pass `include_default=true` and pick the result whose name is `"Default"`. That ID matters in API version `2026-10-21`, where API keys no longer have a top-level `workspace_id`. Code that read a `null` there as "Default Workspace" now tests whether the key's `scope.workspace_id` equals the ID found this way.